**Debugging a tool loop on the Messages API. Where does Claude's reasoning about a tool result show up?**

It arrives in thinking blocks in the responses of the loop. To read this interleaved thinking, the reasoning that happens between tool calls, set `display` to `"summarized"` in the `thinking` parameter. In the Python SDK, with a model such as `claude-opus-5-6`, the argument to `client.messages.create` is:

```python
thinking={"type": "adaptive", "display": "summarized"}
```

Check every response, not only the first. When a request returns a `tool_result`, the response can start with thinking about that result. Look for blocks whose `type` is `"thinking"` and read `block.thinking`. Some responses may have none, since under adaptive thinking Claude Opus 5.6 determines when a result needs more thought.